Just-in-time (JIT) planning is Fiona Fung's name for the approach that replaced heavy pre-planning on the Claude Code team. Speaking at Code w/ Claude SF 2026, she likened it to JIT compiling: "how do you do just the right amount at the right time?" The team's planning ritual shifted away from design docs toward discussions in pull requests (PRs) or prototypes, and it did not do many product reviews. Its process was to prototype, get a lot of internal users on the prototype, and act on their feedback.